`pause_turn` marks one of the two main cases in which server tool execution on the Claude API is not complete when the response arrives. Server tools, such as `web_search`, are run by Anthropic in a server-side loop, and `pause_turn` is the stop reason returned when that loop pauses. The other main exception is a turn that also calls a client tool, meaning a tool that the application executes.